The nightly setup job for a beekeeping-supplies shop can add, list, inspect, edit and remove the addresses where agent notifications are delivered. When its owner adds a step that issues a fresh signing secret, only that step is refused.

On Claude Platform on AWS, those notification addresses are Claude Managed Agents webhooks, and replacing a secret has an IAM action to itself. `CreateWebhook`, `ListWebhooks`, `GetWebhook`, `UpdateWebhook` and `DeleteWebhook` together still leave this route unauthorized:

```text
POST /v1/webhooks/{id}/regenerate_signing_secret
```

The job's IAM policy needs `RotateWebhookSecret` as well, written with the service prefix as `aws-external-anthropic:RotateWebhookSecret`. To confirm afterwards that the call was made, the owner should look among the Management events in AWS CloudTrail, since that is the event type this route produces.